**Menu path for deleting a key in claude.ai**

**Q:** Enterprise plan, old admin key no longer used. What do I click?

**A:** Sign in to claude.ai, open **Organization settings**, and choose **API**. That opens the API settings page, where a Claude Enterprise organization deletes an Enterprise Admin API key. The direct address is https://claude.ai/admin-settings/api-access, the same page where such keys are created.

An Enterprise Admin API key doesn't expire, so don't wait for an unused one to lapse. If you're retiring it as part of a replacement, first make sure that your program runs on the new key and that its calls succeed. Keys created under Centralized Management, which work across a parent organization's organizations, are deleted on admin.claude.com instead.